Fraud prevention and customer service enhancement are the first areas of focus for one bank that is basing its AI transformation on Claude. Anthropic's guide to Claude for the financial industry identifies that bank as Commonwealth Bank of Australia and describes the two areas as its early priorities in the effort.